Some instructions come up again and again in a project: the checklist applied to each code review, or the steps followed for each deployment. In the Code tab of the Claude desktop app (Claude Code Desktop), a repeatable task of this kind suits a reusable prompt that can be called up at the moment it is wanted. These reusable prompts are called skills, and typing `/` lets you browse them.